The Messages API and Managed Agents each report a Claude streaming refusal (a response that a safety classifier stopped while it streamed) in their own way. A Messages API stream finishes with `stop_reason` set to `"refusal"`, and its `message_delta` event brings `stop_details`, which holds `category` and `explanation`. Managed Agents, which is in beta on the Claude API and Claude Platform on AWS, ends the refused turn and lets the session go idle. There, a `"refusal"` in `stop_details.type` or `stop_reason.type` marks the turn as refused.